**What's the sequence of a tool call with Claude, start to finish?**

*I'm sketching the design before coding. What goes back and forth?*

Tool use with the Claude Messages API follows five steps:

1. Send the user message to Claude together with the tool schema, a JSON schema passed in the `tools` parameter.
2. Receive a multi-block assistant message containing text and tool use.
3. Extract the tool call information and execute the function.
4. Send the tool result back to Claude with the complete message history.
5. Receive Claude's final response.

Step 4 needs the whole history because Claude doesn't store conversations, so keep every block of the assistant message from step 2 in your `messages` list.